**The `--environment` flag in the Claude Code CLI**

`--environment` dispatches a Claude Code cloud session to a named self-hosted environment, where sessions run on a runner image that you build and maintain. The CLI creates the session, prints the session ID and a link to the session, and exits without waiting for Claude's reply. The flag requires Claude Code v2.1.224 or later on the machine that runs the command. Self-hosted environments are in public beta on Team and Enterprise plans.

```bash
claude -p "<prompt>" --environment <environment-id> --output-format json
```